**Q: Our archive-workspace job got a 403 last night. I figured any 403 was a generic error with nothing more to inspect. Am I right?**

Not necessarily. The Archive Workspace endpoint (`POST /v1/organizations/workspaces/{workspace_id}/archive`) in the Claude API's beta organization API has its own error code for HTTP status 403, which is `sandbox_egress_restricted`. You will find it as the value of `error.details.error_code` in the response body, so log the body and check that field.

The endpoint can also return the Claude API's general HTTP errors, as any method can. Your job's error handling should therefore test for `sandbox_egress_restricted` and keep a fallback path for other failures.